**What is Pennylane, and does it work with Claude?**

Pennylane is an accounting and financial management platform. Its users are SMEs (small and medium-sized enterprises) and the accounting firms that work for them. It does work with Claude: the claude.com marketplace lists a Pennylane connector, with an "Add to Claude" button on its page. The listing sums up the connector's purpose in one line: "Ask Claude about your Pennylane data: invoices, bank transactions, ledger, financial statements and VAT, read-only." Both a company keeping its books in Pennylane and an accounting firm serving such companies belong to the audience the platform is built for.